`ip_allowlist_enabled` (admin setting "IP allowlist") reports whether access is limited to the addresses in `ip_allowlist_ip_ranges`. `directory_sync_enabled` reports whether directory sync (SCIM) is on. `desktop_extension_allowlist_enabled` (admin setting "Desktop extension allowlist") reports whether members can install only the desktop extensions on the organization's allowlist. All three are Booleans that the Compliance API returns from `GET /v1/compliance/organizations/{organization_id}/settings`, which lists the settings in force for an organization.